Citations are marked mandatory in the quality checklist of the earnings-analysis skill in anthropics/financial-services. Each figure needs a specific source with document and date, and each table needs a specific document reference. The beat/miss analysis cites where its consensus estimate came from, with a date. Changes in guidance cite both the current and the prior guidance. Key statistics carry footnotes with page or slide references, and quotes from the earnings call name the speaker and an approximate timestamp.